The technical lead of a tax-preparation startup runs a tool built on Claude that is only needed part of the year. When the season ends, she wants to switch its credential off, then switch it back on next spring without making a new one.

The Claude API's beta organization API has a pair of endpoints for this. Disable API Key turns an API key off until it is enabled again, and Enable API Key turns a disabled API key back on:

```
POST /v1/organizations/api_keys/{api_key_id}/disable
POST /v1/organizations/api_keys/{api_key_id}/enable
```

She calls the first with the key's ID at the end of the season and the second when work resumes. She avoids Revoke API Key (`/revoke`), because that endpoint turns a key off for good and can't be undone.